**Q: I found a Claude Code plugin repo on GitHub. Can I install it directly from the repository address?**

You can in a terminal session on Claude Code v2.1.337 or later. Type `/plugin install` yourself, and after it type or paste the repository's address:

```text
/plugin install your-org/deploy-helper
```

Three address forms work: GitHub `owner/repo`, an `https://` clone URL that has no username in it, and a `git@` address.

Be careful with this route, because Claude Code shows no confirmation step before installing. Clone the repository and read through the plugin's source before you run the command.